# Team/Enterprise terms and model training in Claude Code

Team/Enterprise terms govern how Anthropic treats the code and conversations of an organization's Claude Code users: they are not used to train models. The exception is an organization that has chosen to provide its data for model improvement, such as through the Development Partner Program. Feedback is handled separately. What you send with the `/feedback` command may be used to improve Anthropic's products and services.